The roadmap-update skill of Anthropic's Product Management plugin lists five categories to check when identifying roadmap dependencies. A technical dependency exists when Feature B requires infrastructure work from Feature A. A team dependency means work is needed from another team, such as design, platform or data. An external dependency means waiting on a vendor, partner or third-party integration. A knowledge dependency means research or investigation results are needed before starting. A sequential dependency means Feature A must ship before Feature B starts, because of shared code or user flow.